**Could I confine my Claude Managed Agents agent to British business sites by listing `co.uk`? It has a dot in it, so it seems like a proper domain.**

The dot doesn't qualify it. `co.uk` is a registry suffix, the ending under which individual sites are registered, and the domain lists for `web_search` and `web_fetch` accept neither a bare registry suffix nor a bare top-level domain. That rules out `co.uk`, `gov.uk` and `com` in both `allowed_domains` and `blocked_domains`.

Name the individual sites instead, each as a full domain such as `example.co.uk`. Every entry also covers its subdomains, and one list has room for up to 64 domains.